The program director at a refugee employment nonprofit has told her team to check whatever Claude writes, but she notices that for new hires "checking" means a quick skim for typos. She needs something to send them to. The AI Fluency for nonprofits course treats checking AI output well as a skill and teaches it under the name Discernment.

Claude Academy's nonprofit tutorial recommends pointing staff to that course from the human-review section of the AI use policy. Its example policy sets a deadline as well: staff who use AI complete the AI Fluency for nonprofits course in their first 30 days. The director adds that sentence directly under the rule that a staff member reviews AI output before it is sent externally, published, or used to make a decision about a person.